**Decision guide: where a Zoom App should keep its OAuth tokens**

One rule comes before any choice of technology. The Zoom Apps security guide in the partner-built Zoom plugin (anthropics/knowledge-work-plugins) says tokens should never be stored in the frontend, which rules out localStorage, sessionStorage and cookies. Tokens belong on the server, and the right store depends on how the app is deployed.

- **Is it a production app or one running on multi-instance servers?** Use Redis. It is fast, scalable and supports TTL (time to live) expiry.
- **Is it a simple app on a single server?** An encrypted session is suitable, with the limitation that it is tied to the server process.
- **Is it serverless, on Firebase or Lambda?** Firestore or DynamoDB gives persistent, managed storage.
- **Is it a complex app with user accounts?** An encrypted database offers full control and encryption at rest.

For the Redis option, the guide provides this example built on `ioredis`:

```javascript
const Redis = require('ioredis');
const redis = new Redis(process.env.REDIS_URL);

async function storeTokens(zoomUserId, tokens) {
  await redis.set(
    `zoom:tokens:${zoomUserId}`,
    JSON.stringify(tokens),
    'EX', tokens.expires_in // Auto-expire with token
  );
}

async function getTokens(zoomUserId) {
  const data = await redis.get(`zoom:tokens:${zoomUserId}`);
  return data ? JSON.parse(data) : null;
}
```

Each user's tokens are serialized with `JSON.stringify` and filed under `zoom:tokens:${zoomUserId}`. Because `'EX'` is given the token's own `expires_in` value, the Redis entry disappears when the token expires. `getTokens` parses the stored JSON, or returns `null` when no entry exists for that user.